**String parameters keep their outer newlines**

String parameters in tool calls from Claude Opus 5.6 retain leading and trailing newlines. For code migrating from Claude Opus 4.1 this is a change, and it affects tools that match strings exactly, so check each of them. In Python, a single trailing newline is enough to make an exact comparison fail:

```python
"done\n" == "done"  # False
```